Every laptop at a manufacturing company already carries a certificate, and the network team wants its inventory MCP server to identify devices by it. Yet the server's records show Claude's tool calls arriving with no certificate attached.

Claude Desktop on 3P supports mutual TLS, in which the client proves its identity with a TLS client certificate, for remote servers in `managedMcpServers`. When such a server requires a certificate, Claude Desktop presents the first matching one from the operating system's certificate store.

The inventory server was treating the certificate as optional. If a server accepts the connection without a certificate, tool calls reach it without one. The team should configure the server to reject the TLS handshake, or to answer HTTP 403, whenever no certificate is presented. Either response leads Claude Desktop to connect again with the certificate.